**Design note: time limits and alerts for Claude Code self-hosted runners**

*Scope.* This note sets timing and monitoring choices for self-hosted runners, based on changes reported for Claude Code 2.1.345 (December 10, 2026).

*Shutdown window: at least 110 seconds.* For runners started with `--push-outcome-on-release`, the release advised giving a runner at least 110 seconds to stop. It also warned that a slow push could hold its session for as long as 15 minutes, so a session held for several minutes after its work ends is not by itself a fault. The same flag carries a disk rule: use a new disk for each session, because resumed sessions on a kept disk can contain old file copies that undo a teammate's work at commit time.

*Liveness probe: two minutes or more.* A liveness probe is a periodic check that a process still responds. On-demand runners were changed to keep trying to register, and `/healthz` did not answer while they did so. A probe with a shorter allowance can treat a registering runner as dead.

*Hooks folder: 60 seconds.* In a breaking change, a runner using `--hooks-dir` could fail to start, or a session on it could, if that folder hung or returned errors for 60 seconds. The folder belongs on storage that responds reliably at startup.

*Alert patterns.* Log lines that alerts may match were changed in this release. Alerts should look for these strings:

```
account workload drained
RefreshToken call:
IssueSessionToken call:
```

The first is the line to match when a runner exits.